**Q: The response from Claude Sonnet 5.5 has thinking blocks in it, but when I print them the text is blank. Where did the reasoning go?**

That is the default behavior on Claude Sonnet 5.5 (`claude-sonnet-5-5`). The `thinking` parameter has a `display` field, and on this model it defaults to `"omitted"`, which returns thinking blocks with empty text. Set it to `"summarized"` to receive something you can read or print. In the Anthropic Python SDK, pass this to `client.messages.create`:

```python
thinking={"type": "adaptive", "display": "summarized"}
```

Then print it from the response:

```python
for block in response.content:
    if block.type == "thinking":
        print(block.thinking)
```

What comes back under `"summarized"` is a summary of the reasoning.